**Q: We push our Claude Code policy to Windows laptops through the registry. If someone opens a Code session inside WSL from the desktop app, that policy follows them automatically, right?**

It doesn't by default. On Windows, Claude Code Desktop can run Code sessions inside a WSL 2 distribution, and the Claude Code process for that session lives inside the distribution. It looks up managed settings (your organization's policy) through the WSL discovery path, which by default reads only the Linux location at `/etc/claude-code`. Windows-only sources never reach it until you opt in.

Deploy this setting through the HKLM registry or the file in `C:\Program Files\ClaudeCode`:

```json
{ "wslInheritsWindowsSettings": true }
```

With that in place, WSL sessions inherit the same policy as sessions on the Windows host.